After years at a company with long planning cycles and separate frontend, backend and design teams, a developer is curious whether he would recognize how software gets built at an AI lab.

In a July 21, 2026 article, Anthropic Deputy CISO Jason Clinton describes Anthropic's software development lifecycle as compressed. It is driven by prototypes and internal adoption, known as dogfooding, more than by lengthy planning cycles. Ideas come from all corners of the organization, and the traditional frontend, backend and design roles are blurred. Reviews and approvals still have humans in the loop but are also driven by agentic loops.

The developer would still recognize the outline. Clinton says Claude Code and Claude Tag transformed and accelerated each stage, yet the stages' names and purposes wouldn't look alien to someone from a traditional organization. Anthropic uses these stages as natural gates in its security processes.